**I've got a folder of STEP and BREP parts that I need as STL and GLB. My understanding is that this is exactly the kind of request the contenta-cad part of the 3D CAD Converter plugin for Claude is meant to handle. Have I got that right?**

You have. In the Claude marketplace listing for the 3D CAD Converter plugin, contenta-cad is described as being for use when a user asks to convert STEP, IGES or BREP files to STL, OBJ, 3MF, glTF/GLB, FBX, PLY or other formats. Your inputs, STEP and BREP, are among the three named starting formats, and STL and GLB both appear among the named targets. The component does the conversion with `cadconvert`, the 3D CAD Converter command-line tool. The plugin is listed for use on a Windows PC, where it runs locally on your files.